Grounding a language model's answer in evidence is easier when the model can consult information that was never part of its training data. With such access, the model leans less on what it memorized, and its text becomes more accurate and more relevant. Pairing an information retrieval step with text generation provides that access, and the pairing is known as retrieval augmented generation (RAG).